**Decision Guide: What to Do with a Piece of Mail in LZ Virtual Mail**

LZ Virtual Mail brings LegalZoom Virtual Mail, a service that digitizes postal mail, into Claude. These questions help a user choose an action for a given item.

**Is there an account?** A LegalZoom Virtual Mail account is required before anything else is possible.

**Is the action available?** Some features depend on the account, the plan, the verification status and the actions available for that particular mail item. An option that exists for one envelope may be absent for another.

**Are the contents needed?** In that case the user can request that the item be opened and scanned, provided it is eligible. The listed tools include `cancel_mail_items_scan` for a change of mind.

**Should the item be kept?** Eligible mail can be archived or organized. For organizing, the listing names `move_mail_items` along with three tag tools: `create_mail_item_tag`, `apply_mail_items_tags` and `delete_mail_item_tags`.

**Should the item be destroyed?** Secure shredding is offered for eligible mail. A corresponding cancellation tool, `cancel_mail_items_shred`, appears in the tool list.

**Does only the read state need to change?** Two tools form a pair here, `mark_mail_items_read` and `mark_mail_items_unread`.

**How soon is the result needed?** Requests that involve physical mail may require processing time. A user who needs the contents of an unopened envelope should allow for that delay rather than assume the scan will appear immediately after asking Claude for it.